A furniture retailer's support chat shows a "typing" indicator while Claude replies. The Python backend currently hides it after a few seconds of silence, which is only a guess about whether the answer has finished.

Two Claude API stream events mark the real boundaries. `message_start` fires once at the beginning and contains message metadata. `message_stop` fires once at the end and signals that the message is complete. Each occurs a single time per message, so the indicator can switch on with the first and off with the second.

```python
with client.messages.stream(
    model="claude-opus-5-6",
    max_tokens=64000,
    messages=[{"role": "user", "content": "How do I care for an oak table?"}]
) as stream:
    for event in stream:
        if event.type == "message_start":
            print("[typing on]")
        elif event.type == "message_stop":
            print("[typing off]")
```

The example uses the Python SDK's `client.messages.stream()` helper and iterates over its events.